**How to manage a skill and its versions with the Claude Skills API**

The Skills API works at two levels. The skill itself lives at `/v1/skills/{skill_id}`, and its versions live in a collection beneath it. An agent in Claude Managed Agents can name a particular version in its `skills` array:

```json
{ "type": "custom", "skill_id": "skill_abc123", "version": "1" }
```

1. **Create the skill.** Send `POST /v1/skills` (CreateSkill). To confirm it exists, call `GET /v1/skills` (ListSkills) for the collection or `GET /v1/skills/{skill_id}` (GetSkill) for its details.
2. **Add a version.** Send `POST /v1/skills/{skill_id}/versions` (CreateVersion). The request addresses the existing skill by its ID.
3. **Review the versions.** `GET /v1/skills/{skill_id}/versions` (ListVersions) lists them, and `GET /v1/skills/{skill_id}/versions/{version}` (GetVersion) fetches one.
4. **Remove what is no longer wanted.** To drop one version, send `DELETE /v1/skills/{skill_id}/versions/{version}` (DeleteVersion). To delete the skill, send `DELETE /v1/skills/{skill_id}` (DeleteSkill).

Check the path before step 4. A `DELETE` that ends at the skill ID targets the skill, and one that continues through `/versions/{version}` targets only that version.

All eight operations are out of beta and work without an `anthropic-beta` header. They still require `anthropic-version` (for example `2026-10-21`) and an API key, given in `x-api-key` or as `Authorization: Bearer <key>`. Creating the agent that references the skill is a Managed Agents call, and that request does need `managed-agents-2026-04-01`.